A tester notices Claude Opus 5.6 remarking on how fast it writes, although nothing in the application's prompts raises the subject and the request had no system prompt at all. The remark has an explanation: the API itself tells the model its approximate writing speed, and the model might bring that up or repeat the text. Searching for a parameter that disables this won't help, as none exists. The origin is the short writing-speed note that the API adds to the system prompt.